**Does the Lightbringer plugin only let Claude see inventions, or other records too?**

It reaches more than inventions. Once the Lightbringer plugin is connected to Claude, you can search and read your intellectual property portfolio, and that portfolio includes four kinds of material: inventions, patent applications, strategies, and reports. Both actions are supported, so you can look for an item and then read it in the same chat. Someone preparing a new invention write-up, for example, could ask Claude to find related patent applications in Lightbringer and then read a relevant report or strategy before starting the draft.